A commercial counsel has ten minutes before a call about a customer's threat of litigation. She wants to know what to do first, what nobody knows yet, and how thorough the search behind the write-up was. The incident brief produced by the `/brief` skill in Anthropic's legal plugin closes with three sections that answer these points:

```
### Recommended Immediate Actions
1. [Most urgent action]
2. [Second priority]
3. [etc.]

### Information Gaps
[What is not yet known and needs to be determined]

### Sources Checked
[What was searched and what was not available]
```

The actions are numbered with the most urgent first, so item one is her starting point. "Information Gaps" tells her what remains to be determined, and "Sources Checked" shows where the search did and did not reach. She gets the brief by running `/brief incident` with the topic.